A learning coordinator at a logistics company, Tomás, has a one-hour gap in next month's training calendar for shift supervisors. He wants material on working with AI agents as a team, it has to fit inside the hour, and he would like participants to have something to show when they finish.

The Claude Academy course "Building Effective Human Agent Teams (Beta)" fits the slot. It has 5 lessons and takes 45 minutes, it includes 1 quiz, and it offers a completion badge. That leaves Tomás about 15 minutes of the hour for discussion. When he lists the course in the calendar, he should note that it is labeled Beta. Its subject is the move from single-player AI, where AI serves as a trusty assistant for tasks, to multiplayer AI, where humans and agents form a team.